**Exact model IDs, please: which 4.x Claude models accept the `thread` parameter?**

Six Claude 4-series models support message threads, the Messages API beta (header `message-threads-2026-08-12`) in which the server holds a conversation so that you send only new messages:

- Opus: `claude-opus-4-8`, `claude-opus-4-7`, `claude-opus-4-6` and `claude-opus-4-5-20251101`
- Sonnet: `claude-sonnet-4-6`
- Haiku: `claude-haiku-4-5-20251001`

Two of these IDs carry a date suffix, the 4.5 versions of Opus and Haiku. An agent running on any of the six can use threads without moving to a 5-series model. For 4-series Sonnet and Haiku, support covers just one ID each.